**Where prebuilt self-hosted workers are available**

Claude Managed Agents can run sessions in self-hosted sandboxes. In that arrangement, a worker is a process on your own infrastructure that claims queued work for an environment and runs the session's tool calls. Anthropic ships prebuilt workers in two forms, the `ant` CLI and the SDK workers for Python, TypeScript and Go, so a team does not have to write one against the Environments Work endpoints.

These prebuilt workers are a beta feature, and the beta label does not vary with the model. No model has them at a more mature status than another. They are reached through the Managed Agents API, which carries beta status for all models on two platforms:

| Platform | API | Status | Models |
| --- | --- | --- | --- |
| Claude API | Managed Agents | Beta | All models |
| Claude Platform on AWS | Managed Agents | Beta | All models |

Beta status has a practical consequence for requests. The Claude API uses beta headers to open up experimental features and new model capabilities ahead of their arrival in the standard API. For self-hosted workers in Claude Managed Agents, the required beta header is `managed-agents-2026-04-01`.

A developer planning a deployment can therefore treat the model and the platform as separate questions from the feature's status. Whether the agent uses `claude-opus-5-6` on the Claude API or `claude-sonnet-5-6` on Claude Platform on AWS, the workers are in beta and `managed-agents-2026-04-01` is the header that the feature requires.